While reviewing a pull request, Omar notices that a teammate has committed a file with her personal options for a Claude Code plugin. It sits in the `.claude` folder, and he doubts that it belongs in the shared repository.

His doubt matches the guidance in the plugin-dev toolkit's plugin-settings skill. Plugin settings files such as `.claude/my-plugin.local.md` are user-local and should not be committed. The skill says to always add two patterns to the project's `.gitignore`:

```gitignore
# Plugin settings (user-local, not committed)
.claude/*.local.md
.claude/*.local.json
```

The first pattern, `.claude/*.local.md`, covers markdown settings files in that folder, and the second, `.claude/*.local.json`, covers files ending in `.local.json`. Omar asks his teammate to drop her settings file from the pull request and to add both lines to `.gitignore` in its place.